**Q: I'm designing a Cancel button. What options do I have for stopping work early, from smallest to biggest?**

A Claude Managed Agents (beta) session with async tools gives you three:

- **One custom tool call:** stop the work in your code, then send a `user.custom_tool_result` event with `is_error` set to `true`. The calling script gets the error, and other scripts continue.
- **One script of the primary thread:** send a `user.message` that asks the agent to end it. The agent might not do so.
- **All open scripts on the threads reached:** send a `user.interrupt` event. It ends every open script of the threads that it reaches and closes their open calls.

If a script must end, use the interrupt.